**If I send both storage settings together and only one fails its check, does the good one still get applied?**

Don't count on a partial success. For a workspace using Enterprise Frontier Safeguards (EFS, in beta), a single Admin API request can set both fields: `inference_data_privacy.safeguards_storage`, which directs Sealed Safety Data to your customer-owned bucket, and `inference_data_privacy.transcripts_storage`, which directs Transcripts and Safety Cases there. If a check fails on either field, Anthropic stops the whole request.

So a problem with the transcripts setting also blocks the Sealed Safety Data setting sent alongside it, and the reverse holds too. Look at `error.details.error_code`, and read the `message` to see whether it lists any changes that were saved. Both fields take type `external` and the same bucket ID.